Hosting a PAC (proxy auto-configuration) script at a plain `http://` address can cause trouble on a Mac running Claude Desktop on 3P. macOS may block the download of a second copy of that script, so commands like `pip` or `curl` in a task run without a proxy even though the app has one. Moving the script to `https://` is the fix. The component that needs this copy is the sandboxed shell.